# Setting up External Storage with the Anthropic Terraform provider

Version 0.2.0 of the Anthropic Terraform provider (2026-12-15) introduced two resource types that work together. `anthropic_beta_external_storage` represents a storage bucket in your own cloud account that Anthropic writes inference data to. `anthropic_beta_workspace` attaches that storage to a workspace through `inference_data_privacy`. Each type also has two data sources, one that reads a single object and one that reads a list.

1. **Have the feature enabled.** Anthropic has to enable External Storage for your organization before you can use it.
2. **Prepare the bucket.** Creating the storage resource also activates it. The bucket, and Anthropic's access to it, must therefore be set up before you create the resource.
3. **List the beta value.** Setting or reading `inference_data_privacy` requires `efs-2026-10-01` in `betas`, on the resource, on the data source or in the provider block:

   ```hcl
   betas = ["efs-2026-10-01"]
   ```

   When it is missing, the API refuses a write with "'inference_data_privacy' is not a valid field." and a read leaves the block out. If you add the value to the resource's `betas` later, that plan shows `inference_data_privacy` as known after apply, and the apply reads it.
4. **Choose a credential that can write the setting.** An Admin API key can't set `inference_data_privacy`. Use an API key that belongs to a user or a service account, or use an OAuth token.
5. **Manage each workspace with one type.** `anthropic_beta_workspace` manages the same workspaces as `anthropic_workspace`. A given workspace should be under one of the two types, not both.